The session resource in Claude Managed Agents, served at `/v1/sessions`, holds state. You create a session to run tasks with an agent, which is a reusable, versioned configuration that you reference by ID. The session's transcript persists until you delete it. Managed Agents is in beta and is not eligible for zero data retention (ZDR), apart from self-hosted Managed Agents under Legacy ZDR.